Claude Sonnet 5.5 and its successor Claude Sonnet 5.6 share a prompt cache read rate: 5% of the base input price. The rate is set per model, in three groups.

| Cache read rate (share of base input price) | Models |
| :---- | :---- |
| 2.5% | Claude Fable 5.2, Claude Fable 5.1, Claude Mythos 5.2, Claude Mythos 5.1 |
| 5% | Claude Sonnet 5.6, Claude Sonnet 5.5, Claude Opus 5.6, Claude Opus 5.5 |
| 10% | Other models |